A language-learning startup lets students chat freely with a Claude tutor. It has Legacy zero data retention (Legacy ZDR) on Claude Platform and wants the tutor on a model that requires data retention, called a Covered Model, while staying under Legacy ZDR.

Two routes exist for supported Covered Models in products that outsiders use. The first is accepting separate terms. Anthropic's Verification Portal offers them after the Enterprise Frontier Safeguards (beta) application is approved and an organization is set to **Customer use**, a setting the company can't undo itself. The second is asking the account team or Anthropic support for the same access without the terms.

The tutor is a promptable offering, since outside users prompt the model and get open-ended responses. That closes the second route, which is reserved for companies with no promptable offering. The startup accepts the separate terms and gives this access only to eligible customers.